**Repacking an edited deck without leftover parts**

Deleted parts survive in a repacked `.pptx` if the earlier output file is still there when `zip` runs. For that reason Anthropic's pptx skill removes the file first and zips from inside the unpacked directory:

```bash
(cd unpacked && rm -f ../out.pptx && zip -XrDy ../out.pptx .)
```

Four steps come between unzipping to `unpacked/` and this one: duplicating slides with `scripts/add_slide.py`, reordering or deleting them in the `<p:sldIdLst>` of `ppt/presentation.xml`, running `scripts/clean.py unpacked/`, and editing `ppt/slides/slideN.xml`. The result is checked last with `python scripts/office/validate.py out.pptx --original deck.pptx`.